**Silent reasoning loss on the Claude API**

Silent reasoning loss means earlier thinking disappears from a conversation without any error, on models with preserved thinking such as `claude-opus-5-5`. It has five causes:

- `"drop_block"` as the `prefix_mismatch_behavior`
- a batch item
- a model switch
- a move to another account
- code that sends no thinking back

Send the beta header `thinking-binding-controls-2026-08-01` and each of the first four leaves an entry. The fifth leaves none, so confirm directly that your requests contain `thinking` blocks.